`Skill(anthropic-skills:<name>)` and `Skill(skill:<name>)` are forms of permission rule in Claude Code, and version 2.1.283 (September 25, 2026) widened what they match when used as deny rules. A `Skill(anthropic-skills:<name>)` deny began to also block that skill when Claude Desktop delivers it as a plugin. A `Skill(skill:<name>)` deny began to match the skill's alias and its display name.